# Why Microsoft Entra ID can send Claude two different emails for one person

An organization that connects Claude to Microsoft Entra ID often uses two mechanisms. SCIM provisioning creates a seat for each person, and single sign-on (SSO) authenticates that person at login. Claude links a login to a seat by email address, its primary identifier, and the two strings must be identical. When SCIM reads the email from one Entra attribute and SSO reads it from another, even a subtle difference blocks access.

An Entra user account holds several email-like attributes, and their values can differ:

| Attribute | What it holds or who uses it |
|---|---|
| `userPrincipalName` | Default SCIM `userName` mapping; may be in employee ID format |
| `mail` | Standard email; commonly used by the OIDC or SAML email claim |
| `proxyAddresses` | Exchange / M365 primary address |
| `otherMails` | Alternative contact emails; may contain aliases or secondary addresses |

The two mechanisms are also configured in separate admin areas. The Claude SCIM provisioning app sits under **Enterprise applications**, while the SSO/OIDC app sits under **App registrations**. IT admins frequently open the wrong one. The word "Enterprise" adds to the confusion: in Entra, "Enterprise applications" is Microsoft's term for integrated apps, and it has no connection to the organization's Claude plan.

This mismatch can arise only where SCIM is in use, which means Claude Enterprise plans and Console organizations that provision through SCIM. Team plans have no SCIM provisioning, so the scenario does not apply to them.